With `bash_20250124`, the Claude API bash tool, Claude makes a single decision: which command to run. It names that command in a `tool_use` block and executes nothing itself. Everything else in the implementation belongs to your application, which owns the shell process where the command runs, the timeout that applies to it, and the safety checks that screen it.